The decision tree in the field classification guide of the instrument-data-to-allotrope skill (Bio-Research plugin) asks what a field is about and routes it to an Allotrope Simple Model (ASM) document. Hardware specs go to `device-system-document`, and software and files go to `data-system-document`. Sample ID, name, type and batch go to `sample-document`. Configurable parameters are sent to `device-control-aggregate-document`, while environmental conditions such as temperature and humidity are sent to `device-control-document`. A direct reading, meaning raw instrument output, goes to `measurement-document`.